A developer at a mid-sized advisory firm wants to reshape Anthropic's advisor workflows for his team, and he wonders whether anyone will look at a fix he sends back. The anthropics/claude-for-financial-advisors GitHub repository, home of the Claude for Financial Advisors plugin, is not actively monitored, so he should not count on a response. For his own fork or adaptation, CONTRIBUTING.md is the file to read: it describes how the plugin is put together and which design rules to keep. It also sets out the CLA requirement, which matters only in case a pull request is ever reviewed. If he finds a security vulnerability along the way, SECURITY.md explains how to report it.